Traffic from inside a company network leaves through a public address, and the public address is what Anthropic compares with your list on each covered request. List those exit addresses rather than private ranges such as `10.0.0.0/8`. If the exit is a shared proxy, adding it means a stolen sign-in or leaked key could potentially be used by an attacker by way of that proxy. This guidance covers the beta IP allowlist in Claude Platform and Claude Enterprise organizations.